Omar, a startup founder, must choose between a cheaper and a stronger model for a feature that writes SQL from customer questions. He found a comparison chart in the Claude Cookbook guide "Text to SQL with Claude" (September 23, 2024) and is tempted to decide from it alone.

The chart shows one recorded run of Promptfoo, an open source LLM evaluation toolkit, on two older models. In that run, Claude 3.5 Sonnet passed the test assertions more consistently than Claude 3 Haiku, but it had higher latency, cost and token usage. The pass rates, latencies, token counts and costs are hardcoded from that run, so they say nothing measured about current models.

Omar should re-run the evaluation with `promptfoo eval` on the current models he is considering, look at the results with `promptfoo view`, and choose the tradeoff between accuracy, speed and cost that suits his use case.